An owner of a Claude-based invoice extractor opens the test inputs and finds the blurry scans and odd layouts that worry them most. Next they read the grades and see that outputs were scored on what actually matters for the app. Those two reactions are what mark a good eval in the `/claude-api build-eval` workflow of the `claude-api` skill. How the eval is shaped counts for far less than that recognition of the inputs and agreement with the grading.